**Removing a stored server password**

Months ago, a bioinformatics student let Claude Desktop remember the password for her lab's compute server. Her department has since turned off saved SSH passwords, and the server now has a new login. She wants to know whether the old password is still stored and how to get rid of it.

The SSH connection dialog in Claude Desktop's Code tab answers both questions. Version 18.19841.1 (2026-12-01) changed the dialog to show Password saved and Forget whenever a password is saved for the connection. That includes a password kept after the organization turned saved SSH passwords off, which is her situation.

She opens the dialog for the lab connection. If it shows Password saved, the password is still there, and selecting Forget deletes it.